A data analyst at an investment firm works mostly with structured numbers, and she wants to know whether Claude's link to IDC research has anything for datasets, queries and exports. IDC Quanta, the Claude marketplace connector to IDC's research library, lists seven tools (named operations Claude can use) under the prefix `qda`:

```
qda_qda_execute_query
qda_qda_export
qda_qda_gather_context_for_dataset
qda_qda_list_attributes_values
qda_qda_list_datasets
qda_qda_list_libraries
qda_qda_list_profiles
```

Four of the names contain `list`, for attribute values, datasets, libraries and profiles. The other three name executing a query, exporting, and gathering context for a dataset. She copies them exactly, noting that `qda` appears twice at the start of each. To use the connector she asks Claude her question in plain language, and IDC Quanta retrieves only the IDC content she is entitled to.